**Q: Our incident runbook has one of those links that opens Claude Code with a prompt, and the prompt has grown into a wall of `%20`s that nobody wants to edit. Is there a tidier way?**

Move the prompt into a skill. Claude Code lets you store a long runbook prompt as a `/skill` in the repository. The `q` parameter of the `claude-cli://` deep link, which holds the URL-encoded text that pre-fills the prompt box, then only has to name that skill.

With this setup, the instructions live in the repository and the link in the runbook stays short. The rest of the flow is unchanged: a click opens Claude Code in a new terminal window, the `q` text is pre-filled, and the engineer presses Enter to send it.